Your organization UUID is the input from which you build the origin, the fixed string that identifies your Access Transparency transparency log (beta). Copy the UUID from the Organization page of the Claude Console at `platform.claude.com/settings/organization`, then write the origin yourself:

```text
axt.anthropic.com/<organization UUID>
```

The Compliance API Activity Feed serves an identical value as `organization_uuid`, but do not take it from there, and do not read the origin from any API response. The UUID is what makes a signed checkpoint yours, so it cannot come from the API under verification.